**Opening access after a trial period**

For six weeks, only the editorial desk at a publishing house could link Outlook, SharePoint, OneDrive, and Teams to Claude. The trial went well, and management wants all staff to be able to connect. Ingrid, the Microsoft Entra administrator, has started adding departments to the allowed list one by one.

She can stop doing that. Access to Claude's Microsoft 365 connector was limited by setting **Assignment required?** to **Yes**, and reversing that setting lets everyone in the tenant, the company's organization in Microsoft Entra, connect again.

In the Microsoft Entra admin center, Ingrid opens **Enterprise applications**, selects **M365 MCP Server for Claude**, opens **Properties**, and sets **Assignment required?** to **No**. She then makes the same change for **M365 MCP Client for Claude**. The setting must be **No** for both apps.